Logging each streamed event in a Go SQL-explainer tool showed Mei whole event structs when all she wanted on the console was Claude's newly written words.

In the Anthropic Go SDK, the text sits two levels down, so two type switches are needed. The first picks out `anthropic.ContentBlockDeltaEvent` from `event.AsAny()`. That event has a `Delta`, an incremental piece of a content block, and the second switch picks out `anthropic.TextDelta` from `Delta.AsAny()`. Its `Text` field is what gets printed. With `stream` created by `client.Messages.NewStreaming`:

```go
for stream.Next() {
	event := stream.Current()
	switch eventVariant := event.AsAny().(type) {
	case anthropic.ContentBlockDeltaEvent:
		switch deltaVariant := eventVariant.Delta.AsAny().(type) {
		case anthropic.TextDelta:
			print(deltaVariant.Text)
		}
	}
}

if stream.Err() != nil {
	panic(stream.Err())
}
```

Events and deltas of other types match no case and print nothing, which leaves Mei's console with only the explanation of her query.